**Q: Zoom Linux bot, meeting not started yet. Retry forever or give up?**

Neither. Retry, but only within a time limit that depends on the error code. The Meeting SDK Bot (Linux) guide in the partner-built Zoom plugin (anthropics/knowledge-work-plugins repository) gives two join errors for this situation, each with its own condition:

- `MEETING_FAIL_MEETING_NOT_EXIST` means "Meeting not started." Retry if the current time is before the meeting's end time.
- `MEETING_FAIL_MEETING_NOT_START` means "Meeting hasn't started." Retry until the meeting's start time.

The two names look alike, so note the difference in cutoffs: the first is bounded by the end time, and the second by the start time.